**I heard exactly three things cause 400s on Claude Sonnet 5.6: forced tool use, prefill and sampling parameters. I've grepped for all three, so am I done?**

Not quite, because those three are given as examples of settings that can return a 400 error on `claude-sonnet-5-6`, and you shouldn't treat them as the complete list. The settings are documented as "Request requirements" in the Claude Sonnet 5.6 migration guide: https://platform.claude.com/docs/en/models/sonnet-5-6/migration-guide#request-requirements. Go through that section and compare it with the requests your project builds. You can also ask Claude to check the project without changing it:

```text
/claude-api list what breaks moving to claude-sonnet-5-6. Don’t edit code.
```